Registering a KMS key with your organization through the Claude API means sending JSON by POST to the host `api.anthropic.com`, at the path `/v1/organizations/external_keys`. Three headers accompany the request in the curl example: `Content-Type: application/json`, `anthropic-version: 2026-10-21` and `Authorization: Bearer $ANTHROPIC_API_KEY`. What the call produces is an external key config, which belongs to the caller's organization and which Workspaces can attach to. The operation is named Create External Key.

```bash
-H 'Content-Type: application/json' \
-H 'anthropic-version: 2026-10-21' \
-H "Authorization: Bearer $ANTHROPIC_API_KEY"
```